**Pooled usage on Claude Enterprise plans**

On the current usage-based Claude Enterprise plan, a seat gives a person access to Claude, but it carries no individual token allowance. Anthropic bills all of the organization's usage together at API rates, and it makes no difference which member consumed the tokens. What this pooling means day to day depends on the plan type.

*Self-serve plans* buy usage upfront as credits, and every member draws from the same balance. One person who uses Claude heavily drains the credits faster for everyone. When the balance reaches zero, usage stops for the whole organization until an Owner purchases more. This shared exposure is the reason monitoring and spend limits matter on self-serve plans.

*Sales-assisted plans* have no balance to deplete. Usage by every member is metered and collected on a single monthly invoice covering the billing period. Here, heavy use by one person doesn't block anyone else; it only raises the amount on the invoice. An organization that wants an upper bound has to create one by setting spend limits.

The two models therefore carry different risks. On a self-serve plan, unchecked consumption ends in an organization-wide stop. On a sales-assisted plan, it ends in a larger bill.

The same control addresses both. A spend limit is a maximum amount of spending, and it is available on self-serve and sales-assisted plans alike. Owners, Primary Owners, and custom roles with the Billing permission set to "Can manage" configure spend limits in Organization settings > Usage to manage the organization's consumption.